Using your own version of `OkHttpClient` with the Anthropic Java SDK takes three steps, and the SDK's available network options should be tried before any of them.

1. In the build, replace the `anthropic-java` dependency with `anthropic-java-core`.
2. Copy the `OkHttpClient` class from the `anthropic-java-client-okhttp` artifact into the project's own code and customize the copy.
3. Construct `AnthropicClientImpl` or `AnthropicClientAsyncImpl` using the customized client.

The implementation classes in the last step are exposed by `anthropic-java-core` and can work with any HTTP client.